An amateur astronomy app runs on `claude-sonnet-4-6`, and members want to see which observing guide an answer relies on. The developer has postponed the work, expecting that attributed answers will first require a move to a newer model.

No move is needed. Search results, the `search_result` content blocks that let Claude cite an app's own text, are available on every model. The supported list includes `claude-sonnet-4-6` as well as `claude-haiku-4-5-20251001`, `claude-opus-5-6` and `claude-fable-5-2`, so this feature doesn't drive the choice of model.

The work lies in the Messages API request. Each guide passage becomes a block with a `source`, a `title` and an array of text `content`, sent in a user message or a tool result. Citations are disabled by default, so every block in the request needs `"citations": { "enabled": true }`. Star charts can't go inside these blocks, because search results support only text content.